**Q: To follow a running Claude Managed Agents session, I assume I have to call `ant beta:sessions:events list` in a loop. Is there a recommended polling interval?**

Polling isn't necessary. The `ant` CLI has a streaming command for watching a session while it runs, `ant beta:sessions:events stream`. Give it the session's ID and `--format jsonl`, and it writes each event to stdout as the event arrives:

```bash
ant beta:sessions:events stream --session-id session_01JZCh78XvmxJjiXVy3oSi7K --format jsonl
```

The `list` command fits a different moment: reading the conversation after the agent has replied. Use `stream` when you want to see events live.